`mandatoryDenySearchDepth` is a top-level setting of Anthropic Sandbox Runtime (srt) that sets how deep its Linux `ripgrep` scan looks for dangerous files in subdirectories of allowed write paths. The default is `3` and the range is `1` to `10`; larger values protect more and run slower. Files in the working directory (depth 0) are always protected. At the default, files are found down to `a/b/.bashrc`, while dangerous directories and a repository's hooks and config are found one level higher, as in `a/.vscode`, `a/.claude/commands` and `a/.git/hooks`.

```json
{
  "mandatoryDenySearchDepth": 5,
  "filesystem": {
    "allowWrite": ["."]
  }
}
```